**What does the classifier review in a Code Mode session with `classifyAllShell` on?**

*I've turned on this setting in Claude Code:*

```json
{
  "autoMode": {
    "classifyAllShell": true
  }
}
```

*I expected that in a Code Mode session the auto mode classifier would now judge the shell commands themselves. Is that how it works?*

No. In a Code Mode session, what the classifier reviews is the code that runs the commands, and that holds even with `autoMode.classifyAllShell` on. The setting's job is to suspend your Bash and PowerShell allow rules in auto mode, and in plan mode while the classifier reviews commands.

The classifier's `hard_deny` and `soft_deny` rules work similarly in Code Mode: they apply to each piece of code as a whole, before it runs. To block a specific tool call made by that code, use a `permissions.deny` rule.